**I'm writing a runbook for activating Google Cloud Storage buckets under Enterprise Frontier Safeguards. Is every 400 a failed check?**

No. In this beta, activating an External Storage (Anthropic's record of your bucket for customer-owned storage) can return two different 400 errors, and `error.details.error_code` separates them.

- **The code is `storage_verification_failed`.** A check on your setup failed. Go through `error.details.failed_checks` and do what each `message` says.
- **The code is absent.** Anthropic refused the bucket's region, project number, or bucket name. Read the error's own `message` for the fix.

Your runbook should therefore test whether the code exists before it looks for `failed_checks`.